Query rates, deviation rates, enrollment rates and monitoring findings are the quality metrics that a study team tracks over time and reviews at its meetings. Every protocol deviation is tracked, and those that recur call for corrective and preventive actions (CAPA). The electronic case report form runs automated edit checks for range, consistency and logic, and queries are managed through to resolution. Anthropic's clinical-trial-protocol skill (`anthropics/life-sciences`) groups these measures as the quality control (QC) procedures of protocol Section 10.8.